Revoking or disabling a customer-managed key does not always stop a Claude Platform workspace right away. If the key had already taken effect, requests can keep succeeding for up to an hour. After that, requests to the workspace fail. Teams running Enterprise Frontier Safeguards (EFS, in beta) with such a key should not read early successful requests as a sign that the key still works.